Aylin's pull request depends on several automated assessments, and she wants a new answer from just one of them, the risk rating her team wrote.

Claude Approvals can rerun a single classifier that the policy uses, either Code Review or a custom classifier. With write access, she posts a new comment with `@claude approvals rerun <classifier>` alone on the first line. For her team's custom classifier:

```
@claude approvals rerun repo/change_risk
```

For Code Review:

```
@claude approvals rerun claude/code_review
```

The pull request must not be a draft, and it must be outside observe mode, where the check ends neutral. On a fork's pull request, a maintainer first vouches for the latest commit by reading the change and commenting `@claude approvals rerun` with that commit's full SHA as the comment's only text. Each run is billed.